When members of a Claude Enterprise organization are stopped from asking for a particular connector in the connector directory, the object that does this is a Connector Request Block. The Claude API's Connectors API, currently in beta, names its type `BetaConnectorRequestBlock`. One block applies to one directory connector, and it can be read with `GET /v1/organizations/connector_request_blocks/{directory_connector_id}`. Organizations on Claude Platform (Claude Console), and any with HIPAA readiness enabled, do not have access to this API.